**The account team case for Claude Opus 5.6 under Legacy ZDR**

Having an Anthropic account team is the third eligibility case for Claude Opus 5.6 under legacy zero data retention (Legacy ZDR). It applies to organizations that neither run a platform offering Claude to their customers nor use a cloud provider. Such an organization asks the team to confirm eligibility. After confirmation, it may use the model under Legacy ZDR internally and in non-promptable offerings with no extra terms. Promptable offerings must wait until it accepts the Platform Zero Data Retention terms, unless terms it signed before cover the model.